While drafting a short history of AI coding tools for a trade newsletter, a freelance writer needs to say which agent Anthropic counts as its earliest, and he wants to attribute the claim properly.

The answer appears on Anthropic's page for the on-demand webinar "Claude Code Live: Origin story, live demos, & best practices." The page invites viewers to join the creators of Claude Code "for a behind-the-scenes look at Anthropic's first AI agent." The agent it means is Claude Code. Since this is the company's description of its own product, the writer can state it that way: Anthropic, on its "Claude Code Live" webinar page, describes Claude Code as its first AI agent. For more background he can watch the session itself, which covers the origin story and development process behind Claude Code.